A compromised AI agent keeps operating during the delays that manual incident response creates. Acting immediately limits that exposure, with measures that run from ending the agent's sessions to revoking credentials at machine speed. This contrast between delayed manual handling and immediate action is the case that Anthropic makes for automated response in its Zero Trust for AI agents guide.